**Q: Can we block people from DMing Claude in Slack? We want the work to happen in channels.**

Yes. An Owner in your Claude organization can turn off direct messages to Claude Tag for the entire organization. For context, Claude Tag (Team and Enterprise plans) treats a one-to-one DM differently from a channel conversation: for a member with a connected Claude account, Claude runs on that person's own claude.ai account in place of a channel's setup. In channels, the exchange stays visible to everyone there and bills to the organization's usage balance. If you aren't an Owner, ask one to switch DMs off.